**Q: What's a minimal audit logger in Python for commands Claude runs via the bash tool, and does it persist anything?**

This wrapper does the job for the Claude API's bash tool (`bash_20250124`). `session` is your persistent shell object, whose `execute_command` method runs a command and returns its output:

```python
import logging

logging.basicConfig(level=logging.INFO, format="%(asctime)s %(message)s")


def execute_and_log(session, command):
    logging.info("command=%r", command)
    output = session.execute_command(command)
    logging.info("output=%r", output[:200])
    return output
```

It logs the command first, runs it, then logs the first 200 characters of the output while returning the full text. As written, it doesn't persist the records: they go to `stderr` by default. Point them at a file or at your logging pipeline to keep them.